**The biggest practical risk in generating variants**

A real production model may turn out not to be properly parametric, and the claude-for-manufacturing variant manifest contract ranks this as the single biggest practical risk for the `design-space-explore` skill. Testing for it has to happen ahead of variant generation rather than afterward. The outcome is recorded in four fields, `ran`, `driving_parameters`, `requested_not_driving` and `external_references_present`, which together form the manifest's `parametric_check` object.

```yaml
parametric_check:
  ran: true
  driving_parameters: ["wall_thickness", "rib_count", "fillet_radius"]
  requested_not_driving: ["hole_pattern"]
  external_references_present: false
```